# Bug ticket: traces from the chart-reading eval are unreadable

**Context.** We are hill-climbing a Claude-powered app that answers questions about uploaded charts. That means running a fixed eval, changing the app and running it again. Each case produces a trace, the transcript file named `vN/traces/<id>_rep<k>.json`.

**Symptoms.**
1. Trace files are huge, and the report shows walls of random characters.
2. The full report viewer has no Summary tab.

**Cause of symptom 1.** The runner pastes each chart into the trace as raw base64. Base64 and binary blobs bloat a trace and render as noise.

**Fix.** Write every image or binary payload to its own sidecar file, then put a markdown reference at the point in the turn where the payload appeared. Images use `![](<path from flow root>)`, and anything else gets a link:

```markdown
![](baseline/assets/chart_017.png)
[uploaded spreadsheet](baseline/assets/sales_017.xlsx)
```

The file and folder names above are our own. With these references the report shows a thumbnail, and the analyzer subagent that proposes changes can still open the real file. The analyzer only gets the exact paths of traces whose `<id>` is in `_state.json.train_ids` (or a scratch directory of copies), with an instruction to read nothing else under `traces/`.

**Rejected fix.** Someone suggested replacing every chart with `<[binary: 12kB]>`. A bare placeholder is for payloads that genuinely aren't worth keeping, and here the charts are the input being judged.

**Symptom 2 is not a bug.** Only `baseline/` exists so far. The report builder, full or lite, can run on the flow directory straight after the baseline. With a single variant on disk (or no `_state.json` yet) the full viewer shows only the Evals and Transcripts tabs. Summary appears once there is a second variant to compare.